**I use Claude Pro in my browser. How do I change the title of one chat, or get rid of it?**

On the web version of Claude (claude.ai), look for the conversation in the left sidebar. If it isn't there, open your recent chats at claude.ai/recents, which shows your full chat history. Hover over the conversation, click the "⋮" button that appears on the right side, and select "Rename" or "Delete." Deleting takes one extra step: a confirmation prompt appears, and you have to click "Delete" again. These steps apply to Anthropic's consumer products, such as Claude Free and Claude Pro.